**If the Claude API starts returning a value my Java SDK has never seen, will my app crash?**

*I've been burned by this with other clients whose enums blew up on unknown values.*

Avoiding that failure is the reason behind the Anthropic Java SDK's design here. A plain Java `enum` is not trivially forward compatible: when an API begins responding with a new value, a closed `enum` could cause runtime exceptions. So `Model`, `AnthropicBeta` and the SDK's other enum-like types are open classes instead of `enum` types. Their openness also works in the request direction, since each one can be created from any string with `of(String)`:

```java
Model model = Model.of("some-new-model");
AnthropicBeta beta = AnthropicBeta.of("some-new-beta-2026-01-01");
```